**Q: How does `/add-commerce-flow` confirm that the new flow is actually wired in?**

Step 5 (Verify) of this commerce-builder plugin command, from the repository anthropics/commerce-agents, makes three checks:

1. The skill index in the agent's static prompt lists the flow, through `SkillRegistry.names` or the port's equivalent.
2. The linter passes on the changed backend, as does the type checker when the project has one. On a port, meaning a project that ports the tool contracts and handlers instead of importing the Python registry and executor, they must also pass on the registry and executor.
3. The eval cases load in the project's harness, or at least parse as JSON.